A developer writing a telescope-scheduling agent for a university observatory has one announcement string for its exhaustive setting and no plan for when to send it. Sending it every turn seems wasteful, and nothing yet tells the model when the setting ends.

The Python orchestration mode example on Claude Platform, a session switch for default fan-out to parallel subagents, splits the lifecycle across three strings. Each travels as a mid-conversation system message, which the model and platform must support.

| String | Form | Timing |
|---|---|---|
| `MODE_ENTER` | full text | once, when the mode turns on |
| `MODE_REFRESH` | one line | only after several user turns |
| `MODE_EXIT` | exit notice | once, when the mode turns off |

A constant governs the spacing of the refresher:

```python
TURNS_BETWEEN_REFRESHERS = 10
MODE_REFRESH = "Orchestration mode is still on. Use the Workflow tool; see its standing consent section."
```